One question with one response is something most models manage well; the gap between them shows up in tasks that need repeated rounds of tool calls and thinking. That finding came from a team with years of production use of every major model family. Its CEO, Andrew Lee, said other models drift off track after a few iterations and that “Claude can just iterate a lot longer at a high quality level.” The company is Tasklet, whose product then ran on Claude Sonnet 4.6 and Claude Opus 4.6.